**`network.requireHostMatch` in srt**

`network.requireHostMatch` is an option of the Anthropic Sandbox Runtime (srt) network proxy that checks whether a request names the host and port it is actually sent to. It looks at the Host header, the TLS server name and the absolute-form authority. If one of them does not name that host and port, the proxy answers 421 before the `filterRequest` callback is asked, and the refusal is recorded as a violation.